Effort on Microsoft Foundry (hosted on Azure) is a Messages API feature that adjusts how many tokens Claude spends when responding; Managed Agents is not listed for it there. Seven models support it: Claude Opus 5.5, Claude Opus 5, Claude Opus 4.8, Claude Sonnet 5.6, Claude Sonnet 5.5, Claude Sonnet 5 and Claude Haiku 5.5. That set is shorter than the eighteen models listed for effort on Microsoft Foundry (hosted on Anthropic).